**Q: Several of our workers download the ZDR eligibility list file in parallel, and some get 429s. What's the cap, and what do the other errors mean?**

Your organization can download Anthropic's zero data retention (ZDR) eligibility list file up to five times a minute. Past that, the Claude API returns a 429, and you wait 60 seconds. One download for each version is enough.

The other errors on these beta requests:

- **404 on the download:** find the newest version again and use its ID.
- **403 on either request** (listing versions or downloading): the credential lacks the required role, which is developer or higher.
- **503 on either request:** try again.